An online shoe store resizes thousands of catalog photos through a slow custom tool. The developer, working from Anthropic's sample Python loop for async tools on the Claude Messages API, added interim output such as "1,200 photos done". Then she branched on the result's `status` to find which results were interim reports. Every branch went the same way.

With async tools, the app answers a slow call right away with a first running result, a `tool_result` block whose `status` is `"running"`. A progress update, which sends new output while the call continues, has that same `status`. The field can't separate the two.

The distinction is still required. Once progress updates are added, the sample's `add_results` function, which puts tool results in `messages`, has to tell a first running result from an update. It needs information other than `status` to do so.